Admin Settings is where an admin can toggle Claude Cowork off for an organization, and the switch can be made at any time. Cowork is the capability through which Claude completes multi-step tasks in files and tools that users choose. Admins can also manage Cowork access across teams with role-based access controls.